**A conversation about an inherited warm-up script**

A new engineer on a chat product found a boot script that called the Claude API with `max_tokens: 1` and ignored the answer. She asked a colleague what it was for.

"It fills the prompt cache before users show up," he said. "The API caches the prompt prefix up to a `cache_control` breakpoint, and that call writes it early. The one-token limit is the old workaround. Today the value to send is `max_tokens: 0`."

"Is one token worth the change?"

"With zero, no output tokens are billed and there is no reply to throw away. The response has `content: []` and `stop_reason: "max_tokens"`. It also reads clearly. You had to ask me what the script did, whereas a zero-token request can only mean one thing: write the cache, produce nothing."

She suggested cloning the production request and changing that single number.

"Nearly. Our traffic uses adaptive thinking, so carry over `thinking` and `effort` exactly. But production streams, and `stream: true` fails with `invalid_request_error` at zero tokens. So do `output_config.format` and any `tool_choice` of `{"type":"tool"}` or `{"type":"any"}`. Those have to come out of the clone."

Her last question concerned the timer that repeated the call through the idle overnight hours.

"That exists because entries expire. On the default cache, gaps mean re-warming at least every 5 minutes. The other option is the 1-hour TTL, `ttl: "1h"`, which lets the timer fire less often. During the day, when real requests arrive more often than every 5 minutes, they keep the cache warm themselves and the timer adds nothing."